Card spend is a section of the business-pulse skill in Anthropic's Small Business plugin, included if Ramp or Expensify is connected. From Ramp, the skill sums the week's transactions with `ramp_get_transactions` and calls out any single transaction over 500 in the business's currency. It reads the account balance with `ramp_get_ramp_business_account_balance`, which is read-only. From Expensify, it uses the read-only `Search` for card spend and to count expenses without receipts.